**TestDino's `health` tool**

`health` is a TestDino tool that AI agents reach through the TestDino MCP server. According to the `testdino-health` skill in the TestDino plugin (anthropics/claude-plugins-community repository), the tool confirms five things:

- PAT validation status
- connection status
- organization access
- project access
- available modules for each project

The plugin's README suggests this prompt for verifying access in a new chat:

```text
Use the TestDino connector. Call health and tell me which projects I have access to.
```